Two requests can come up after an eval of a Claude app runs under the claude-api skill. One is fitting oddly shaped results to the report, which needs the field definitions; a custom adapter works only with the full viewer, `build-report.mjs`. The other is a user asking for a view the deliverable lacks, for instance a chart, a diff on the page or a dashboard when the lite report is in use. That view becomes an additional page, and the deliverable stays. Both cases are covered by `shared/evals/report/SCHEMA.md`, the second under "Pages beyond `report.html`".